**Q: I'm new to Claude Code, and I really miss how my terminal copies text as soon as I select it. In fullscreen rendering that seems to be gone. Can I get it back, and will I still be able to scroll?**

Yes to both. Set the environment variable `CLAUDE_CODE_DISABLE_MOUSE` to `1`. That turns off mouse tracking in Claude Code's fullscreen rendering, which preserves your terminal's native copy-on-select behavior. For scrolling, the keyboard still works: use `PgUp` and `PgDn`.

To apply it every time `claude` runs, add it under the `env` key in `~/.claude/settings.json`:

```json
{
  "env": {
    "CLAUDE_CODE_DISABLE_MOUSE": "1"
  }
}
```